One matter's files are to stay unread during work on another unless `Cross-matter context` is `on`. Context comes from the active matter's `matter.md`, and outputs go to that matter's folder:

```
~/.claude/plugins/config/claude-for-legal/ip-legal/matters/<matter-slug>/
```

With workspaces enabled but no active matter, the user is asked to run `/ip-legal:matter-workspace switch <slug>` or say `practice-level`. In-house users have the feature off by default and work from practice-level context. These matter-workspace rules belong to the trademark `clearance` skill in the `ip-legal` plugin of Anthropic's anthropics/claude-for-legal repository.